`BetaManagedAgentsMultiagent20261001Params` is the SDK type that describes the `multiagent_20261001` block of a Claude Managed Agents agent (beta), the block that turns on dynamic workflows. It has that name in both the Python and TypeScript SDKs. The type arrives in the SDK release that adds dynamic workflows, and that release also types every `workflow_run.*` event. For Python, the minimum version is 1.13.0. The block it covers looks like this in Python:

```python
multiagent={"type": "multiagent_20261001", "workflows": {"type": "enabled"}}
```